Rahul, a data engineer, is designing a table to hold a nightly copy of his organization's automation identities. His manager wants to see what each one is called, what role it has, and who created, changed or retired it.

The example response of the Claude API's List Service Accounts endpoint, `GET /v1/organizations/service_accounts`, shows eleven fields on a service account:

- Descriptive fields: `id`, `name`, `description`, `organization_role` and `type`
- Creation: `created_at` and `created_by_actor_id`
- Update: `updated_at` and `updated_by_actor_id`
- Archiving: `archived_at` and `archived_by_actor_id`

Rahul can model his columns on these names. To have archived accounts in the copy, he must set `include_archived=true`, since the default leaves them out. His job authenticates with an OAuth access token that has the `org:admin` scope; Admin API keys are not accepted.